Lucas, a DevOps contractor, has pointed a client's Claude Code workers at an in-network proxy that adds saved credentials to requests. He assumes the proxy now confines all traffic and plans to skip the outbound restrictions on the worker hosts.

He shouldn't. This is the self-hosted Agent Proxy (public beta, needs Claude Tag) in a Claude Code self-hosted environment (public beta on Team and Enterprise plans, off by default). A runner, the program that executes sessions, registers and polls through the Agent Proxy by default once pointed at it. Claude Code on that runner sends each session's requests to the Agent Proxy, including requests to `api.anthropic.com`.

Routing requests through the proxy doesn't block other paths. Lucas must still apply the runner egress rule to each runner, because only that rule stops a session from reaching other hosts directly.